Nikolai's TypeScript connector stores CAD files that engineers send from Claude. His catch-all handler prints every exception's message to the log and passes the same message back to the caller. One day he finds a storage link sitting in a log line.

Anthropic's sample for file uploads (`@modelcontextprotocol/server` 2.4.0, experimental MCP extension `io.modelcontextprotocol/files`) sorts errors in the `tools/call` handler into two kinds. A `ProtocolError` is rethrown unchanged. Any other error becomes a generic `complete` result with `isError: true`:

```ts
} catch (error) {
  if (error instanceof ProtocolError) throw error;
  return {
    resultType: "complete",
    isError: true,
    content: [{ type: "text", text: "The tool failed. It might have done part of its work." }]
  };
}
```

For logging, Nikolai should record the error's type and leave out its text, because the text can hold a URL. The upload URL and `requestState` must also stay out of results and errors.